# Returning to earlier work in Claude Code: `/resume`, `/rewind` and `/restart`

Three Claude Code commands sound alike but act on different things. One switches conversations, one moves back within a conversation, and one relaunches the program.

**Switching conversations.** `/resume [session]`, also available as `/continue`, reopens a conversation by its ID or name. Without an argument it opens the session picker. Background sessions, which keep running detached from a terminal, are marked `bg` in the picker.

Choosing a background session that is still running swaps two conversations. This happens whether you pick it from the list or pass its ID or name. The conversation you were in moves to the background, and your terminal attaches to the running session. Pressing `←` on an empty prompt takes you to agent view, where the conversation you left is listed too. Before v2.1.285, Claude Code refused the request and told you to open the session with `claude attach` or stop it first.

**Moving back in time.** `/rewind` stays in the current conversation and returns it, the code, or both to a previous point. It can also summarize from a message that you select. `/checkpoint` and `/undo` are its aliases.

**Relaunching.** `/restart`, alias `/update`, restarts Claude Code and resumes the same session, which applies an update that has already been installed. Run it when the footer offers it after an update installs. Its conditions are specific:

- Claude Code v2.1.288 or later
- a Pro, Max, or Ultra plan
- a native install on macOS or Linux, with WSL excluded